**`gradle init` for the Kotlin MCP client project**

`gradle init` initializes the project for the Kotlin client in the Model Context Protocol (MCP) "Build an MCP client" tutorial. It runs inside a new directory named `kotlin-mcp-client`. When it runs, select **Application** as the project type and **Kotlin** as the programming language. On macOS or Linux the steps are:

```bash
mkdir kotlin-mcp-client
cd kotlin-mcp-client
gradle init
```

The IntelliJ IDEA project wizard is an alternative way to create the same kind of Kotlin application.